**Q: A teammate told me I'd lose voice mode and my claude.ai connectors if I sign in to our company's Enterprise Admin Console organization from Claude Code. Is that right?**

Your teammate is right, and the list is a little longer. While a developer is signed in to the Enterprise Admin Console organization from Claude Code, four things aren't available: Remote Control, cloud sessions, voice mode, and connectors from the developer's claude.ai account. Anthropic stated this limit in its November 20, 2026 changelog entry, which introduced Claude Code management in the console as a beta. The restriction is described as applying while you are signed in to the organization.